Changing many repositories at once, such as updating every service to a new lint config, can be handled with a separate thread and pull request for each repository. A migration away from a deprecated library can likewise be broken into threads that follow shared project instructions, with newly found bugs sent to the same conversation. Anthropic gives these as coding uses for the redesigned Claude projects beta on Team and Enterprise plans.